**Q: Yikes, a deployment response shows a budget amount of "2500" USD. Is that really a $2,500 cap?**

It's $25. A Managed Agents budget amount is expressed in cents, so "2500" means twenty-five dollars and "500" would mean $5. The sample deployment returned by the Claude API's beta Unpause Deployment endpoint has this `budget`:

```json
"budget": {
  "max_list_cost": {
    "amount": "2500",
    "currency": "USD"
  },
  "type": "limit"
}
```

The budget's `type` is `limit`, and `max_list_cost` pairs an `amount` with a `currency`. Note that `amount` is a JSON string rather than a number, so parse it first and then divide by 100 to display dollars.